"Prefix," as used in the Claude Cookbook guide "Cost Optimization on the Claude API," means an agent's system prompt together with its tool schema. It is fixed content, already in place before a single user turn is added. For the guide's claims adjuster agent, built for the fictional Acme Insurance, the prefix therefore covers both the system prompt with its embedded underwriting manual and the schema of the agent's tools.